**How to scope a Claude Managed Agents rollout on Claude Platform on AWS**

Claude Platform on AWS provides the Claude API on Anthropic-managed infrastructure through AWS, with IAM authentication and AWS billing. The steps below use what had been released by May 29, 2026, for a team building an agent that runs build and test jobs.

1. **Pick the place for tool execution.** Tools could run in Anthropic's infrastructure or, from May 19, 2026, in a self-hosted sandbox, which Claude Managed Agents offered as the alternative.

2. **Confirm the features exist on AWS.** Self-hosted sandboxes arrived on Claude Platform on AWS on May 29, 2026, in the same release as Managed Agents webhooks and multiagent orchestration.

3. **Bring in whoever manages IAM.** That release added new IAM actions and a managed policy named `AnthropicSelfHostedEnvironmentAccess`. Review both before the first deployment.

4. **Plan for tool changes during a session.** Since May 19, 2026, Claude Managed Agents had allowed the MCP server and tool configurations associated with an active session to be updated. A runbook for adding a test-reporting MCP server can describe an update to the running session.

5. **Leave Claude Opus 4.8 fast mode out of the AWS estimate.** Fast mode, which generates output tokens faster at premium pricing, was released for Claude Opus 4.8 on May 28, 2026 as a research preview on the Claude API only. Claude Opus 4.6 fast mode was deprecated that day, with removal roughly 30 days after launch.